Inference profile IDs on Amazon Bedrock have two parts: a prefix, such as `us.` or `global.`, and the base model ID of a Claude model. Splitting `global.anthropic.claude-opus-5-5` gives the prefix `global.` and the base ID `anthropic.claude-opus-5-5`. The combined string is what to pass on the `bedrock-runtime` endpoint. Prefixes are listed per model, so check which ones a given Claude model has before building the ID.